**Q: So Miro's influencer manager trusts Claude Cowork enough to let it make the big calls on creator content by itself?**

No. Nicole Judson, Influencer Marketing Manager at Miro, told Anthropic that humans never leave the loop in her Claude Cowork workflow. She put the division of labor this way: "Cowork handles the volume, but every high-stakes call still comes to me." Her trust in the output has two sources, by her account: the high level of specificity she has built in, and continued human involvement. Judson's Influencer Content Reviewer gives influencer scripts and captions a first pass against the event brief, and she said she still stepped in on anything requiring creative judgment.